Hana, a QA engineer, tests against a shared staging site at `https://staging.example.com/dashboard` instead of a server on her laptop. She wants that exact page beside her Claude session.

In the Claude Desktop Code tab, the `url` field of an entry in `.claude/launch.json` sets the address that the preview opens. External addresses may include a path, so `"url": "https://staging.example.com/dashboard"` is allowed, although a localhost address with a path would be rejected.

Two conditions come with it. An address that isn't localhost goes through the same site approval as any new site that Claude opens in the preview. And if Hana's organization has policies that restrict external sites in the preview, those still apply to an address set in `url`.